**Q: If the user sees the install prompt and ignores it, can my MCP client go ahead anyway?**

It can't. Under SEP-1024, a Model Context Protocol (MCP) proposal created on 2025-07-22, an MCP client with one-click local server configuration MUST get explicit approval through an affirmative action, for example clicking a button or ticking a checkbox. Silence doesn't count: the client must not proceed with the installation when consent is denied, and equally when consent is simply not given. The client MUST also offer the user a way to cancel the installation. All of this applies before any install or configuration command is executed. For today's authoritative wording, check the current MCP specification, because SEP-1024 is preserved as a historical record.